The right repair for a rejected Compliance API key depends on what went wrong. Re-enabling or replacing the key fixes one that is unrecognized, deactivated or expired, the condition reported as 401 Unauthorized. Creating a key with the missing scope, or switching to the right key type, fixes a different condition. That same status can also mean organization settings refused a project or file delete. It is 403 Forbidden.